The `/review-contract` skill of Anthropic's Legal Productivity Plugin, which reviews a contract against an organization's negotiation playbook, tells Claude to structure its output in five parts. They appear in a fixed order under these Markdown headings:

```
## Contract Review Summary
## Key Findings
## Clause-by-Clause Analysis
## Negotiation Strategy
## Next Steps
```

The review therefore opens with identifying details about the contract and closes with specific actions to take.